Tomasz set up a Discord bot for Claude Code some weeks ago while organizing a tabletop gaming club, and he no longer remembers who he let in or whether the token was saved.

Running `/discord:configure` with no arguments gives him the picture. This skill, part of the Discord plugin in Anthropic's `claude-plugins-official` repository, tells Claude to read both state files and report:

- whether the token is set, showing the first 6 characters masked if it is
- the DM policy, with its meaning in one line
- the allowed senders, as a count and a list of display names or snowflakes (Discord's user IDs)
- pending pairings, as a count with codes and display names if any
- the number of guild channels opted in

The token comes from `~/.claude/channels/discord/.env` and the rest from `access.json` in the same folder.